**Pull request description: shared bad-input handling for eagerly streamed Claude tools (TypeScript)**

**Why.** Our streamed Claude API requests now set `eager_input_streaming: true` on user-defined tools, which makes the client responsible for checking tool input.

**Enabling.** `betaZodTool()` and `betaTool()` (Tool Runner, beta) accept the setting as an option from `@anthropic-ai/sdk` 0.136.0. Packages on older versions use `const tool = { ...betaZodTool({...}), eager_input_streaming: true }`. The Python equivalent is `@beta_tool(eager_input_streaming=True)`.

**Validation.** The manual loop calls `schema.safeParse(block.input)` after `finalMessage()`, and a failure takes the same path as invalid JSON. The raw SSE client runs a strict `JSON.parse` on the accumulated fragments first, then validates. A Python manual loop would use a pydantic model or explicit type checks after `get_final_message()`.

**Error result.** Both clients hold the `tool_use` block at that point, so they skip the tool and send Claude the raw text for another attempt:

```ts
function invalidInputResult(toolUseId: string, rawInput: string) {
  return {
    type: "tool_result",
    tool_use_id: toolUseId, // e.g. "toolu_01..."
    is_error: true,
    content: JSON.stringify({ INVALID_JSON: rawInput }),
  };
}
```

`JSON.stringify` replaces string concatenation here because the bad input may contain quotes that need escaping.

**Exception policy.** The handler around stream consumption catches only the SDK's error for unparseable tool JSON, and its retries have a cap. `RateLimitError`, `AuthenticationError` and the other typed API errors are rethrown.

**For reviewers.** Please confirm that no catch-all remains, since one would treat a rate-limit or authentication failure as malformed input.